# Glossary: Terms You Meet in Claude's Message Batches API

**Batch processing.** A pattern in which many requests are submitted together and run asynchronously, as opposed to being sent one by one for an immediate reply. On Claude Platform, the Message Batches API implements it for Messages requests. It halves costs (a 50 percent reduction) and increases throughput, which suits large volumes of work where cost matters and no one is waiting on an instant answer.

**Message Batch.** The object that the system creates from the Messages requests you submit. It can contain up to 100,000 Message requests or up to 256 MB, and the first of those two limits to be reached sets the ceiling.

**Polling.** Checking a batch's status repeatedly to learn whether processing has ended. Results become accessible when every message has completed or when 24 hours have passed, whichever is sooner.

**Workspace.** The scope, in the Claude Console, that a batch belongs to. You can view every batch created in the Workspace that your request runs in, along with its results.

**Spend limit.** A limit configured for a Workspace in the Claude Console. Batches run concurrently and at high throughput, so they might go slightly over it.

**Results window.** The 29 days after a batch is created, during which its results can be downloaded. The count starts at creation, not at completion. Once the window closes, the batch itself can still be viewed, but the results can no longer be downloaded.

**Zero data retention (ZDR).** The Message Batches API is not eligible for ZDR. Asynchronous processing requires storage, and the data is retained for 29 days.